**Q: I had a long chat with Claude in Outlook on my laptop yesterday, but it's not there on my desktop. It doesn't show up in Excel either. Is sync broken?**

Nothing is broken, because there is no sync. Claude for Outlook stores chat history locally in your browser using IndexedDB, the browser's local database, and it does not sync that history across devices or browsers. A conversation from your laptop won't appear on your desktop, or in a different browser on the same laptop.

The gap in Excel has a separate cause. History is specific to a combination of three things: the add-in surface (which Office app's add-in you are using), your user ID, and your organization ID. Your Excel history and your Outlook history are therefore kept apart.